**`spawn.sh` for `--on-work`**

`spawn.sh` is an example spawn script, called by `ant beta:worker poll --on-work` once per claimed work item in self-hosted Claude Managed Agents. The work item arrives as JSON on stdin. `--on-work` doesn't set `ANTHROPIC_WORK_SECRET`, the per-session credential, so the script extracts and exports it before starting the container:

```bash
#!/bin/bash
ANTHROPIC_WORK_SECRET="$(jq -r '.secret // empty')"
export ANTHROPIC_WORK_SECRET
exec docker run --rm \
  -e ANTHROPIC_SESSION_ID -e ANTHROPIC_WORK_ID -e ANTHROPIC_ENVIRONMENT_ID \
  -e ANTHROPIC_BASE_URL -e ANTHROPIC_WORK_SECRET \
  my-sdk-worker-image
```

The secret must never be logged, and `ANTHROPIC_ENVIRONMENT_KEY` isn't forwarded, since it gives access to every session in the environment.